Get Session Thread, the beta Claude API endpoint at `GET /v1/sessions/{session_id}/threads/{thread_id}` that returns one thread of a Managed Agents session, lists three headers, and each is marked optional. `anthropic-version` takes a string. `anthropic-beta` takes an array of `AnthropicBeta` values. `anthropic-workspace-id` takes a string. Only the beta header is typed as an array; the other two hold a single string each.